**A plugin in your settings points to a marketplace you never added**

Your Claude Code settings can list a plugin whose marketplace, the catalog it comes from, hasn't been added on your machine. Claude Code records that situation as a load failure. The wording is the same one you would get from a failed install command, for example `Marketplace "claude-plugins-official" not found`. To see it along with other load failures, type `/plugin` in a session and open the panel's **Errors** tab.